**Seeing a subagent's words before its message is complete**

Partial text from a subagent is available in Claude Managed Agents (beta) multiagent sessions, provided the client asks for it on that subagent's own thread stream. What streams is plain assistant text written in the thread; the reply sent to the coordinator is excluded in every case. With the session id as `{sid}` and the thread id as `{tid}`, the request is:

```
GET /v1/sessions/{sid}/threads/{tid}/stream?event_deltas%5B%5D=agent.message
```

The brackets are percent-encoded in the query. Decoded, this is `event_deltas[]`, the same opt-in parameter that the session-level stream takes.